**Runbook review: two irreversible clicks**

A colleague drafted a runbook for handling risk detection flags in Claude Managed Agents. Risk detection flags agents for risky acts in their sessions, and the draft uses a support triage agent that acted on instructions hidden in a ticket. Three lines drew comments.

*Draft: "Archive all of the agent's sessions. We can restore the ones we need."*
There is no restoring them, since archiving can't be reversed and an archived session may lose its files. The sessions do need attention, because they keep their original tools after the agent changes. The line should say to interrupt running sessions and then decide per session between updating its tools and archiving it.

*Draft: "Dismiss the flag to clear the list, and revisit it later."*
Dismissal is meant for a flag that is a mistake, and it can't be taken back either. When it does apply, the action is **Dismiss session**, found in the menu (⋯) on the session's row. The triage agent really did follow the hidden instructions, so its flag calls for a fix.

*Draft: "Fix the agent."*
Name the fix. For this triage agent, it is turning off the tools that the agent doesn't need.